`--words-per-line` is an override flag of `quickdesign video subtitle`, the captioning command of the QuickDesign CLI, and it is applied on top of a style preset. The QuickDesign skill in the anthropics/claude-plugins-community repository warns Claude against setting `--words-per-line 1` together with the `minimal` style, because that defeats the style's purpose. One word per line is a `tiktok` style choice. The `minimal` preset shows 8 words per line and is meant for editorial, brand ad and professional content, so it can be called without the override:

```bash
quickdesign video subtitle ./final.mp4 \
  --style minimal \
  -o ./final-subbed.mp4 --wait
```